**Does the overdue invoice reminder in the retiring QuickBooks plugin for Claude use the same tone no matter how late the invoice is? I figured it was one template.**

That isn't how it is described. The `chase-overdue-invoices` skill in the "[Retiring] Intuit QuickBooks" plugin sends payment reminders for invoices "with tone matched to aging", so the tone follows the age of the invoice. Its description also tells Claude to always use the skill when a user makes requests such as "send a reminder", "send reminder to invoice" or "remind about invoice". The connector is retiring, with removal from the directory on Dec 22, 2026 and shutdown in January 2027.